# Reference: failures an Anthropic Go SDK error handler should know after December 2026

An error handler in a Go program that calls the Claude API has four groups of changes to absorb from the December 2026 releases of the Anthropic Go SDK.

**New API error codes**

| Code | Version | Date |
|---|---|---|
| `mcp_server_name_invalid` | 2.22.0 | 2026-12-14 |
| `organization_mcp_servers_disabled` | 2.25.0 | 2026-12-18 |
| `organization_media_urls_disabled` | 2.25.0 | 2026-12-18 |
| `schema_compilation_rate_limit_exceeded` | 2.25.0 | 2026-12-18 |
| `cmek_not_approved` (message creation) | 2.26.0 | 2026-12-21 |

**Relocated plugin error types**

Existing codes also moved. In 2.22.0, beta callers saw the error and details types for `scan_pending`, `scan_failed`, `registration_pending`, `plugin_name_taken`, `skill_name_taken` and `unsupported_charset` leave the beta namespace and drop the Beta prefix, so references to the old type names need updating. The same release took the `organization_member` variant out of a plugin installation setting's target.

**A 400 that comes from Amazon Bedrock**

Token counting on the SDK's Bedrock client was added in 2.23.0 (2026-12-16). At that release, Bedrock accepted counting for some models only, addressed by foundation model ID. It answered 400 for every other model and for a `us.` inference profile ID. On that path, a handler should point to the model identifier as a likely cause.

**Refusals in tracing**

Teams that monitor through OpenTelemetry have an additional signal: 2.22.0 put the refusal category on the client's spans.